Four chores make up the Sunday maintenance script at a dance studio whose Claude assistant works from stored documents: go through everything, inspect one item, fetch one, and remove one. The developer assumes that all four calls are written the same way.

Three of them are. On `client.files`, the TypeScript SDK's entry point to the Claude Files API, `retrieveMetadata`, `download` and `delete` each take a plain `await`. The exception is `list()`, which is consumed with a `for await...of` loop that yields one file per pass.

```typescript
import Anthropic from "@anthropic-ai/sdk";

const client = new Anthropic();
const id = "file_011CNha8iCJcU1wXNR6q4V8w";

for await (const f of client.files.list()) console.log(f.filename);

const meta = await client.files.retrieveMetadata(id);
const response = await client.files.download(id);
await client.files.delete(id);
```

From SDK 0.119.0 on, these calls go out with no beta header. The Files API isn't available on Amazon Bedrock or Google Vertex AI.